Is the credential bad, or does the account lack a role? Those are the two questions behind authentication failures on Claude in Microsoft Foundry. A wrong API key or an invalid Microsoft Entra ID token is the thing to look for when the reply is `401 Unauthorized` or `Invalid API key`. A missing Azure role-based access control (RBAC) assignment, such as **Cognitive Services User** or **Foundry User**, is the possible cause to examine when the reply is `403 Forbidden`.